When someone connects Superclock to Claude for the first time, or asks what this iPhone alarm plugin can do, a dedicated skill applies. It walks through connecting Superclock and afterwards confirming that a device is signed in. That device is an iPhone, although a Mac is the alternative for timers. The Claude marketplace lists this skill as `superclock-onboarding`.